**I added `*.example.com` to the allowed list and figured that covers the whole domain, but Claude can't open `example.com`. Also, `*.github.io` does nothing. What am I missing?**

Two matching rules for the built-in browser's domain lists in Claude Desktop on third-party (3P) explain this. A `*.` wildcard matches all subdomains but leaves out the bare domain, so add `example.com` as its own entry. That plain hostname entry brings in `www.example.com` as well, though no other subdomain. The second problem is the public suffix: in `builtinBrowserAllowedDomains`, the app disregards wildcards such as `*.github.io` or `*.co.uk`. Name each site under such a suffix by its own hostname.